Certain Zoom report APIs take only UTC, which is why the Zoom plugin's `build-zoom-rest-api-app` skill (anthropics/knowledge-work-plugins) says to check each endpoint's API reference. To express a local time in the Zoom REST API, a developer writes `yyyy-MM-ddTHH:mm:ss`, which relies on the `timezone` field. To express UTC, as in `"start_time": "2025-03-15T10:00:00Z"`, the value follows `yyyy-MM-ddTHH:mm:ssZ`. The marker that separates the two formats is the `Z` suffix.